A finance analyst at a furniture retailer gets a message from the regional director asking why gross margin fell in EMEA this quarter. Her usual routine takes four separate steps: drafting the SQL, running it, working out the cause, and building something visual for the dashboard.

Claude Cowork can take the whole request in one task. It writes the SQL, runs it against the warehouse, explains in plain English what is driving the number, and produces a chart spec, a description of the chart to add to a dashboard. She points Cowork at a folder holding her schema export, metrics library and data dictionary, connects the warehouse under Customize → Connectors, and pastes the director's question. She then asks for the SQL, the run, the drivers of the move and the chart spec, and gets the query, the chart and the explanation together.